Each branch of a garden-center franchise has its own small stock server, and the head-office developer has been connecting them to Claude one by one. After the latest batch, the log shows `exceeds limit 100`.

The message comes from the tunnel client of an MCP tunnel in Claude Enterprise, and it means that the tunnel is over its route limit. A route is the entry that matches a connector URL's subdomain to one MCP server, so a route per branch adds up quickly.

The developer has three options. He can remove routes, such as those for closed branches. He can move some routes to another tunnel, keeping in mind the separate limit of 10 tunnels. Or he can ask the company's Anthropic account team about the route limit.